**We're consolidating S3 buckets next quarter. How hard is it to detach the one our Enterprise Frontier Safeguards workspace uses?**

You can't simply clear it yourself. On Claude Platform on AWS, once a bucket is saved under **Safety Case and Transcript storage** (where Anthropic sends Transcripts and Safety Cases for your team to read), that setting can't be cleared while the workspace remains on Enterprise Frontier Safeguards (EFS, in beta). Moving to another bucket is possible, but ask your Anthropic account team before you do it. Stopping use of your bucket altogether takes the workspace off EFS.

There's a second constraint. As soon as a workspace uses the bucket, the bucket is tied to that Anthropic organization, and its storage destination can't be deleted. Plan the consolidation on the assumption that this tie is permanent.